**`openssl rand -hex 32` for a new server API key**

`openssl rand -hex 32` generates the key that replaces the sample server API key, `<pick-a-strong-server-api-key>`, in self-hosted Claude Managed Agents. That sample is publicly known, and when you upgrade from 0.17.0 or earlier, the new release won't start with it. Make the replacement on the running release at a time when no session is running. Once the servers restart, a client still sending the sample gets a `401` error. Someone may have used the sample, so revoke environment keys you don't recognize and check agents and vault credentials for changes.